Viktor compared logs on both sides of his LLM gateway and found nothing removed on the way back. The response that the upstream sent to a Claude Code auto mode request was already missing the field he expected, `safeguard_results`, before the gateway touched it.

Auto mode's server-side checks return their outcome in that field: at the top level of a non-streaming response, or as `delta.safeguard_results` in the final `message_delta` event of a stream. When the upstream's own response lacks it, the gateway's routing is the thing to examine. Viktor checks that the route ends at a Claude model and that the request arrives in a format the upstream accepts. If the route is correct, another explanation remains, which is that the server-side checks might not have reached that platform yet.